**Claude compared with traditional OCR**

Claude's advantage over traditional OCR (optical character recognition) systems comes from its reasoning: the prompt can specify exactly what should be transcribed. The Claude Cookbook recipe "How to transcribe documents with Claude", which runs `claude-opus-5-5` through the Anthropic Python SDK, demonstrates this with a Stack Overflow screenshot. The image was sent with the instruction "Transcribe the code in the answer. Only output the code." The reply held just the code from the answer, a short Python snippet that began with `import os` and `import base64`.